Claude Haiku 4.5 and Claude Haiku 5.5 are priced differently on the Batch API, the service for discounted asynchronous requests. Haiku 4.5 has a single rate, while Haiku 5.5 has a rate for each side of a 100,000-token prompt threshold.

| Model | Prompt length | Input per million tokens | Output per million tokens |
| --- | --- | --- | --- |
| Haiku 4.5 | One rate listed | $0.50 | $2.50 |
| Haiku 5.5 | Up to 100,000 tokens | $0.05 | $0.25 |
| Haiku 5.5 | Over 100,000 tokens | $0.25 | $1.25 |